**A mistyped tag key or too much grouping**

Mistype a tag key so that it names a tag your organization hasn't created, group by it, and the Usage and Cost Analytics API rejects the request. The tags page in claude.ai, https://claude.ai/admin-settings/tags, shows the tag names to compare with. A correct key can still be refused if the request breaks a limit on grouping by project or project tag, and then the message tells you which limit to satisfy. Both failures arrive as `400` errors in this beta feature (header `analytics-usage-cost-2026-08-24`).